A white-label chatbot builder hosts Claude-powered assistants for hundreds of small shops on Google Cloud. The product manager wants to add a plan tier that passes Anthropic's encrypted-copy storage feature on to those shops, and an engineer starts down the same setup path that a company would follow for its own app.

That is the wrong path for this goal. The feature is Enterprise Frontier Safeguards (EFS), in beta, and its standard setup on Google Cloud's Agent Platform has Cloud Storage buckets in the customer's project hold encrypted copies of covered prompts and responses. A company that offers EFS to its own customers follows a separate procedure instead: the Google Cloud setup steps for platforms. Because the chatbot builder is extending EFS to the shops it serves, the engineer switches to those platform steps.